To give feedback on a system's architecture, a user can click components in an SVG diagram, write a comment on each, and have those comments folded into a generated prompt. When the whole diagram is too much, layer filters and connection filters focus the canvas on particular parts of the system. This interaction model is what the code map template prescribes, one of the templates for the playground skill in the Playground plugin of Anthropic's claude-plugins-official repository, where a playground is a self-contained interactive HTML file.